**Claude apps gateway, `provider: anthropic` upstream. Long thinking pauses kill the turn: requests sit open around 20 minutes, then `502` or `504`. Cause?**

Two things happen in sequence. First, Claude Code ends the stream, because after its first response event it carried only keepalive pings. Claude Code then sends the request again without streaming, and each of those replies takes longer than the gateway's `timeouts.upstream_ttfb_ms` wait or the proxy's own timeout. In the proxy log this looks like one or two requests open for about 20 minutes each, with `502` or `504` errors after them.

The remedy is to raise `CLAUDE_STREAM_IDLE_TIMEOUT_MS` for your developers, which addresses the first step, where Claude Code ends the stream.